Where should the sign-in tokens go? A developer building a chess coaching platform asks this after connecting an agent to a game-archive service protected by OAuth. Her first attempt to store them is refused by the server.

Self-hosted Claude Managed Agents keeps tokens for an OAuth-protected MCP (Model Context Protocol) server, the kind of server that supplies an agent's tools, in a vault credential of type `mcp_oauth`. That credential requires encrypted storage. The self-hosted server refuses it unless the server has an encryption key or a secret manager, and either one is enough.

The Kubernetes and Docker Compose installs set the encryption key, so they already meet this condition. If her server has neither, she needs to give it an encryption key or a secret manager before storing the credential. Refreshing the tokens also requires the token endpoint's exact hostname in `mcp.allowed_hostnames`.